# Feature audit: can our plant-care chat interface run on Claude unchanged?

The app is built on an OpenAI SDK. This audit walks through its screens and records what happens when the backend targets Anthropic's OpenAI SDK compatibility layer, which is meant primarily for testing Claude and comparing it with other models.

**Model picker: edit.** The `model` field needs Claude model names, for example `claude-opus-5-6` or `claude-sonnet-4-6`.

**Live typing effect: keep.** `stream` and `stream_options` are fully supported. The reply-length slider works with `max_tokens` or `max_completion_tokens`, and the `END` stop sequence is fine because `stop` handles every non-whitespace sequence.

**Leaf photo upload: keep.** A `user` message can carry an `image_url` content part, and its `url` is fully supported. The quality toggle mapped to `detail` does nothing, as that sub-field is ignored.

**Voice notes and attachments: disable.** Content parts of type `input_audio` or `file` return a 400 error.

**"Expert mode" switch: redesign.** It inserts a `system` message partway through the chat, which OpenAI's API allows. The layer lifts every `system` and `developer` message out, concatenates them with a single newline (`\n`), and supplies the string as the top-level `system` field ahead of all turns.

**"Think harder" button: branch by model.** Claude 5 and later models and Claude Mythos Preview already think by default, so omit `thinking`. Other models, such as Claude Sonnet 4.6, need `{"type": "enabled", "budget_tokens": N}`, where `N` is at least 1,024 and less than whichever output cap is set.

**"Show reasoning" panel: hide.** Responses from the layer contain no thinking. Filling this panel requires the native Claude API, which can return summarized thinking.